**Local redirect URIs: exempt from domain rules, still reviewed**

Local redirect URIs, in Linked billing (Claude Platform OAuth, beta), are the ones whose host is `localhost`, `127.0.0.1`, or `[::1]`. They're free of the requirement to sit on the homepage's domain, and the Claude Console leaves them out of its domain check when a live app is changed. One consequence remains: modifying such a URI on a live app sends the app to Anthropic's review, which limits new connections to test users until approval. Invoiced-billing organizations have no such review.